**I'm packaging a skill inside a Claude Code plugin. I figured it goes in `.claude/skills/` like the others and people type `/my-skill`. Right?**

Both details are different for plugins. A plugin skill sits in a `skills` folder directly under the plugin, with no `.claude` segment:

```text
<plugin>/skills/<skill-name>/SKILL.md
```

It is invoked with the plugin's name as a prefix, in the form `/plugin-name:skill-name`. A skill named `deploy` in a plugin named `release-tools` would be typed as:

```text
/release-tools:deploy
```

Claude Code loads a plugin skill wherever that plugin is enabled, so its availability follows the plugin's status and not a home directory or repository path. This makes plugins one of the ways to distribute a skill to a whole team.